No spoken-or-silent question is needed when a user wants static images animated into a reel, or describes the video as "no audio", "B-roll", "motion only", "Pinterest aesthetic" or an "OOTD reveal". Wording of that kind points strongly enough toward a silent clip that Claude simply proceeds with that format. The list of signals belongs to the `quickdesign` skill in the anthropics/claude-plugins-community repository, which teaches Claude to plan and generate videos and images through the QuickDesign CLI.